A catering company's ordering assistant shows blank chat bubbles just before it pauses for a slow supplier quote. The developer renders every content block, and the blank ones are `thinking` blocks.

The assistant uses async tools on the Claude Messages API. The application answers the quote call with a `tool_result` whose `status` is `"running"`, and Claude calls the `wait` tool when it has nothing else to do or say. On some Claude models, text written before any tool call, `wait` included, can arrive as a `thinking` block instead of a `text` block. With the default `thinking.display` setting on those models, that block is empty.

The interface therefore can't count on a `text` block for words that precede a tool call. The developer should check the model's `thinking.display` settings, and give Claude a tool that sends the user a message for reports that must be shown.